**`user_profiles.create` arguments and result in Python**

`user_profiles.create` on the Anthropic Python SDK client registers a customer as a user profile for Linked billing, a Claude Platform OAuth beta. It takes the customer's `name`, and your own customer ID goes inside `external_user_details` under `reference_id`. The returned object has the profile's `id`, for example `uprof_01HV9Z`.

```python
import anthropic

client = anthropic.Anthropic()

profile = client.user_profiles.create(
    name="Example Customer Inc.",
    external_user_details={"reference_id": "cust_2abc3def"},
)

print(profile.id)
```